Live translation, Claude's feature for talking in person across two languages on one shared phone, includes a disclosure step before the session begins. The user should tell the other person two things ahead of tapping "Start": that AI is doing the translating, and that the conversation will be saved as text in the user's chats. The feature is a beta in Claude for iOS (iPhone only) and Claude for Android, available on Pro, Max, and Ultra plans.